Pixel coordinates keep failing a grant-writing nonprofit's assistant. It navigates funder portals inside a full virtual desktop, guessing from screenshots where fields are, and it loses track when a portal opens a second tab or downloads a PDF.

The browser use tool suits this work. Anthropic launched it on August 19, 2026, as `browser_toolset_20260801`, a client toolset for driving a browser that the developer's own application hosts. It works inside a browser viewport instead of a whole desktop and reads the page itself: the accessibility tree, elements, forms, and tabs.

On top of screenshot-and-click control, it adds element references, form input, tab management, and download reporting. File upload is opt-in, so attaching proposal documents requires the developer to enable it. At launch, the toolset was available on the Claude API for Claude Fable 5, Claude Mythos 5, Claude Opus 5, Claude Sonnet 5, and Claude Opus 4.8.